A podcast show-notes agent on Claude Mythos 5.2 fetches full episode transcripts through a tool. To make requests cheaper, its developer replaces each transcript with a one-line stub a few turns later.

This breaks preserved thinking. Every `thinking` block's `signature` records all the messages before it, so once a transcript changes, the later blocks no longer match. The request then fails (`error`), or the reasoning after the edit is lost (`drop_block`).

Pruning old tool results counts as prefix surgery, along with snipping history and removing content after a cache breakpoint to save cost. These are Tier 4 (Stop) causes, the most severe tier. No workaround exists, and the remedy is to stop doing them. The API's own server-side context editing and threshold compaction are different and never count as edits.

One exception applies: a secret, personal data or injected text should still be removed from the conversation.